`daytona/`, `modal/` and `vercel/` are three of the webhook-started Claude Managed Agents self-hosted sandbox demos in Anthropic's claude-quickstarts repository. `daytona/` is a FastAPI app that starts a Daytona sandbox per session running the Python SDK worker. `modal/` is a Modal app that starts a Modal Sandbox per session, with a per-session Volume at `/workspace`, running the same Python SDK worker. `vercel/` is a Vercel Function that starts a Vercel Sandbox per session running the TypeScript SDK worker.